**The `model` field of `SubagentOptions`**

`model` is an optional field of `SubagentOptions`, the argument of `context.callAgent`, which listeners (event-driven TypeScript scripts) in the email-agent demo of Anthropic's claude-agent-sdk-demos repository use to prompt a subagent for a structured response. The field accepts one of three strings: `"opus"`, `"sonnet"` or `"haiku"`. When it is omitted, the call defaults to haiku, which the demo chose for speed.

```typescript
model?: "opus" | "sonnet" | "haiku";
```